**A nonexistent branch or commit versus a failed clone**

Suppose a Claude Managed Agents session (beta, Claude API) asks for a branch or commit that the repository does not contain. The `session.error` event for that case has the error type `repository_checkout_error`. A report that the repository could not be cloned uses a different value, `repository_clone_error`. A client reading events from `GET /v1/sessions/{session_id}/events` distinguishes the two cases by checking `error.type`.